`client.post` in the Anthropic Python SDK sends a request to a path that you supply, which makes it a way to call endpoints that aren't documented. `client.get` and the other HTTP verbs serve the same purpose. The SDK is typed for the documented API, yet these requests still respect options set on the client, such as retries. In this example, `/foo` is a placeholder path.

```python
import httpx2

response = client.post(
    "/foo",
    cast_to=httpx2.Response,
    body={"my_param": True},
)

print(response.json())
```